For complex tasks, giving every consideration its own AI call often performs better than packing all of them into a single call, Anthropic states in its March 2026 article on agent workflow patterns. Splitting work this way also lets separate engineers each own and tune an individual agent without getting in one another's way. Anthropic calls that separation of concerns and lists it among the benefits of the parallel workflow.